A chief information officer at a regional grocery chain has watched a small AI trial go well in her merchandising team, and now the board wants to know what leadership must decide before the whole company uses it. She is looking for something that lays out those decisions in order.

Anthropic published an article on September 14, 2026, titled "Deploying AI from pilot to production", filed under the Perspectives category and the Claude Enterprise product. It introduces a guide that Anthropic wrote with Accenture. The guide shares seven considerations for taking enterprise AI from pilot to production, along with the decisions leadership needs to make to get there. The article itself is a three-minute read that summarizes the guide's contents and points readers to the full guide, which is where the seven considerations are worked through.